A backend developer's Claude Code cloud session fails, and she wants more detail than the runner's general log offers. She asks Omar, who operates the team's self-hosted environment (runners executing sessions inside the company network, in public beta on Team and Enterprise plans), whether he has to add logging of his own.

He doesn't. Each session's child process writes a separate debug log. On failure, the runner surfaces the tail of that log alongside the session in claude.ai/code, so the developer can read the last lines there herself.

For more than the tail, Omar checks the runner log. The runner keeps a failed session's debug log on disk and prints its path there. The exception is a runner started with `--remove-session-state`, which doesn't keep the failed session's log on disk.